**Q: `ant auth login` works nicely on my laptop, but it wants a browser and a person clicking through it. What should our CI jobs and containers use to authenticate to Claude?**

Use Workload Identity Federation (WIF). It provides non-interactive authentication on Claude Platform for CI, servers and containers. The `ant auth login` flow is an interactive OAuth sign-in meant for local development and scripting on your own machine. Its `--no-browser` flag helps on a remote host, but someone still has to open the printed authorize URL and paste the returned code into the terminal. After you configure WIF, run `ant auth status` in the workload: it prints the credential source the `ant` CLI selected, and federation is one of the sources it reports.